# Worked Example: From One Sentence to Two Apollo Searches

The `/apollo:prospect` skill belongs to the partner-built Apollo plugin for Claude Code and Cowork. Users invoke it directly and pass a description of their ideal customer profile (ICP), which arrives as `$ARGUMENTS`. One of the skill's own examples is this request:

```
/apollo:prospect CTOs at fintech startups, 50-500 employees, New York
```

**Splitting the request into filters.** The skill sorts a description into company filters and person filters. On the company side, industry or vertical keywords such as "fintech" go to `q_organization_keyword_tags`, and an employee range such as 50-500 goes to `organization_num_employees_ranges`. Company locations go to `organization_locations`, and specific domains, when a request names any, go to `q_organization_domains_list`. On the person side, job titles such as CTO map to `person_titles`, seniority levels to `person_seniorities`, and where a person is located to `person_locations`.

**The company search.** The skill calls `mcp__claude_ai_Apollo_MCP__apollo_mixed_companies_search` with three of the company filters: `q_organization_keyword_tags` for the vertical, `organization_num_employees_ranges` for size and `organization_locations` for geography. It sets `per_page` to 25.

**The people search.** After the top companies have been enriched with company data, the skill looks for decision makers with `mcp__claude_ai_Apollo_MCP__apollo_mixed_people_api_search`. It passes `person_titles` and `person_seniorities` taken from the ICP and limits `q_organization_domains_list` to the domains of the enriched companies, so the CTOs it seeks work at those fintech firms. This search also uses a `per_page` of 25.

Another of the skill's examples, `/apollo:prospect SDR leaders at companies using Salesforce and Outreach`, is invoked the same way, with the whole description written in plain English after the command.